Imagine a grader crashing midway through an eval of a Claude application while the runner quietly records 0 for that case. The headline number now includes a score that reflects no judgment of the model's answer. The same contamination follows from silently scoring timeouts, unparseable outputs, tools that threw, responses clipped at `max_tokens`, or API and rate-limit errors that outlasted the retries, and a silent pass does as much damage as a silent zero. The requirement that prevents this is that infra failures be distinguished from model failures.